Anthropic does not control which tools plugin developers make available, and it cannot verify that the tools will work as intended or stay unchanged. Users are therefore told to use plugins only from developers they trust. This caution appears on the Claude marketplace listing for the Vanta connector, the plugin for reading from and managing a trust management program within Vanta.